Last spring a solar-installer quoting tool proved to Anthropic that it administers its Google Cloud project, which made the project a linked cloud account. This week the team set up Claude Models on Google Cloud (Anthropic managed) in that same project. A developer proposes deleting the old link and starting again so that the new setup is picked up.

Only Anthropic can unlink an account, and a refresh is what fits here. It is meant for Claude Models on Google Cloud (Anthropic managed) or Claude Platform on AWS set up after the account was linked. A refresh verifies the account again and links the account's new Claude Platform organization to yours.

You can't undo that organization link yourself, so check for reasons to wait first, as before any link. Then open the account on the Verification Portal's **Linked accounts** page and click **Refresh**.